The knowledge-synthesis skill in Anthropic's enterprise-search plugin ties confidence in a search result to its freshness on a four-step scale. A result from today or yesterday gives high confidence for current state. One from this week gives good confidence. One from this month is moderate, because things may have changed. Anything older than a month brings lower confidence, and the skill tells Claude to flag it as potentially outdated.